Buried in a beekeeping advice app is a forty-line helper that walks through each outgoing request, hunts for the final piece of content worth reusing, and tags it. The developer maintaining it suspects the helper is unnecessary.

Automatic prompt caching in the Claude API makes that choice itself. When `cache_control: { type: "ephemeral" }` sits at the top level of a Messages request, beside `model`, `max_tokens`, `system` and `messages`, the last cacheable block in the request is the one that gets cached. No content block has to be marked, so the helper can be deleted. The TypeScript SDK call becomes:

```typescript
const response = await client.messages.create({
  model: "claude-opus-5-6",
  max_tokens: 16000,
  cache_control: { type: "ephemeral" }, // last cacheable block is cached
  system: hiveManagementGuide,
  messages: [{ role: "user", content: "How do I spot a failing queen?" }],
});
```

This automatic form is the recommended one. Marking specific blocks by hand remains available for cases that call for fine-grained control.